**Q: I'm new to the admin side of the Claude platform. How do I see who's in our organization, and how do I pull up just one person if I already have their ID?**

Two read endpoints in the Claude platform's beta organization Users API cover this. List Users returns the organization's members:

```
GET /v1/organizations/users
```

Get User retrieves a single member of the organization, identified by the user ID you put in the path:

```
GET /v1/organizations/users/{user_id}
```

Both use the GET method. The difference is only the `{user_id}` segment: leave it off to list the membership, or add it to look up one member.